**One of our workspaces uses Enterprise Frontier Safeguards. Could I point a job that summarizes patient notes at it, just for a short trial?**

Please don't, even briefly. Patient notes that identify a person are protected health information (PHI), and PHI must not be sent to a workspace that uses Enterprise Frontier Safeguards (EFS).

EFS is one of Anthropic's three data handling arrangements for the Claude API, alongside legacy zero data retention and HIPAA readiness, and its zero data retention (EFS ZDR) is in beta. EFS is not a HIPAA-eligible service, and Anthropic's Business Associate Agreement (BAA) does not cover it. For an organization that handles PHI, HIPAA readiness is the arrangement to use: a signed BAA, a HIPAA-enabled organization, and eligible API features.